**I'm new to the Zoom Meeting SDK and working in React Native. Could you walk me through what happens, start to finish, when my app opens a meeting?**

The "React Native Meeting Embed" guide in the partner-built Zoom plugin for Claude describes a typical flow of four steps:

1. Your backend issues an SDK JWT, a token for the mobile client.
2. The app initializes the SDK with `initSDK`.
3. The app either joins the meeting with `joinMeeting` as an attendee, or starts it with `startMeeting` as the host, using a token called the ZAK.
4. The app handles the meeting lifecycle and calls `cleanup` during teardown.

Only the first step is performed by the backend; the remaining three happen in the React Native app.